Anyone who needs the pre-made M5Stack Cardputer projects, the dependencies and the Claude Code skill gets all of them from one place, a GitHub repo. Detailed, step-by-step guidance is there too, in the full README. That repo is the home of the project files for the Code w/ Claude 2026 Makers Station, and its downloaded folder is what the user later points Claude Code to.